A logistics-software vendor audits the leftover bucket in its Claude cost report. The developer has ruled out the obvious culprit, since staff do pick a product code for their chats, yet the bucket is never empty.

The bucket is the set of rows where `tags.claude_apps` is `null` in the Usage and Cost Analytics API's report on chat and session tags (beta header `analytics-usage-cost-2026-08-24`). Three of its expected sources have nothing to do with forgetful staff:

* Usage from apps in which members have no way to set tags.
* Some usage in a chat or session that is tagged, because the app didn't send the tag along with it.
* Usage that took place in a project but has no project recorded.

Rows like these appear even when the tag is required. The audit should label them as expected and avoid presenting them as a count of skipped tags.